An application can resend its full history, old reasoning included, when a user follows up after a tool exchange on Claude Haiku 4.5. The Claude API removes the finished cycle's thinking block on its own, and those tokens no longer use context window space. One turn earlier, when the `tool_result` was posted, that same block was still part of the input. Earlier Haiku models, Sonnet models before Claude Sonnet 4.6 and Opus models before Claude Opus 4.5 act the same way by default. They are the models that strip previous thinking blocks.